**Q: Claude Tag reaches Google Cloud fine from our existing channels, but a new channel gets refused. Why?**

A new Slack channel gets its own agent, with its own token subject, except in cases such as a public channel shared across workspaces in your Enterprise Grid. Each group DM also gets its own agent, as does each direct message from a member without a Claude account.

If your provider's attribute condition lists exact subjects (`assertion.sub == "<full subject>"`), it refuses each new agent until you add that agent's subject. Check your other rules too. Whichever form the condition uses, exact or prefix, any IAM grants or VPC Service Controls rules that name individual agents need the new agent added as well.